**Why a PDF appears along the way**

A teacher watching Claude prepare a lesson deck notices a PDF in the working folder, although she asked for slides and pictures of them. The PDF is an intermediate file. In the pptx skill from Anthropic's anthropics/skills repository on GitHub, turning slides into images takes two stages with two different tools.

Stage one hands the `.pptx` to LibreOffice through the skill's wrapper script, which produces a PDF:

```bash
python scripts/office/soffice.py --headless --convert-to pdf output.pptx
```

Stage two feeds that PDF to `pdftoppm`:

```bash
pdftoppm -jpeg -r 150 output.pdf slide
```

Here `output.pdf` is the file from stage one, and the last argument, `slide`, becomes the start of each JPEG filename. The resulting images are what Claude looks at during the skill's visual check of the deck.